`client.beta.sessions.create`, called in Python with only an agent ID and an environment ID, completes the first half of the two-step session lifecycle in Claude Managed Agents (beta). A session is an agent instance inside an environment.

```python
session = client.beta.sessions.create(
    agent=agent.id,
    environment_id=environment.id,
)
```

Here `agent` and `environment` are resources created earlier. Because the call has no `initial_events` (events supplied at creation), no work begins yet. The second step, sending a user event to the session, starts it. Samples like this one mostly need changes on Amazon Bedrock.